Getting the built-in shell tool behavior from the Claude API depends on which tool type a request declares. Suppose a team hand-writes a tool schema, labels the tool `"bash"`, and expects it to act like Anthropic's own. What the team has created is an ordinary user-defined tool that merely shares the name. The fix is to drop the custom definition and declare the Anthropic-defined tool whose `type` is `bash_20250124` and whose `name` is `bash`, passing no `input_schema` with it.